**Plain path or `@` path: choosing in `ant`**

Whether a file name needs an at-sign in the `ant` CLI depends on what the receiving field expects. A string inside a stdin body or a structured flag value needs the `@` to signal that the file's contents should replace it, as in `system: "@./prompt.txt"`. A flag that already expects a path takes the path alone. Uploading to the Claude API shows the second case:

```sh
ant files upload --file ./report.pdf
```

The flag here, `--file` on `files upload`, natively takes a file path.